**Q: I'm leaving Claude Sonnet 4.6. Apart from Claude Sonnet 5.6, what current Claude models could I look at?**

Three other models make up the current lineup. Prices are base input / output rates per million tokens.

| Model | Price | Thinking | Reliable knowledge cutoff |
| :--- | :--- | :--- | :--- |
| Claude Fable 5.2 | $8 / $40 | Adaptive (always on) | Jun 2026 |
| Claude Opus 5.6 | $4 / $20 | Adaptive (always on) | Oct 2026 |
| Claude Haiku 5.5 | From $0.10 / $0.50 | Adaptive | Jun 2026 |

With adaptive thinking, the model determines how much to think, steered by the effort parameter. Size limits won't separate these options: each has a 1M-token context window and a 128K-token max output on the synchronous Messages API, matching Claude Sonnet 4.6.